# Postmortem: the nightly triage job that never reported back

**Background.** A team ran a ticket-triage agent on Claude Managed Agents, the hosted service in which Anthropic runs the agent loop and each run is called a session. Their own client started a session with a `user.message` kickoff and read the session's event stream.

**What happened.** Partway through one run, a tool-use event arrived whose `evaluated_permission` was `ask`. The client logged the event and took no further action. The next morning the call was still paused, and a follow-up message from an engineer went nowhere.

**Cause.** A tool call marked `ask` waits for a `user.tool_confirmation` from the client, and it waits indefinitely. The agent was not using async tools, so the paused call also blocked new messages. A second defect hid the first: the client left its loop on every `session.status_idle` event, including one whose `stop_reason` was `requires_action`, so the process exited and nobody was listening.

**Fixes adopted.**

1. The client now answers each `ask` event with `user.tool_confirmation` at the moment that event arrives.
2. Custom tools have their own branch. An `agent.custom_tool_use` event is treated as a custom tool call, separately from the confirmation path, because the two kinds of tool event need different handling.
3. The loop ends in only two situations: on `session.status_terminated`, or on `session.status_idle` with a `stop_reason` other than `requires_action`. An idle event carrying `requires_action` keeps the loop running.
4. During the audit, the team also found that the kickoff was being sent before the stream was connected. The order was reversed, so the event stream is opened first and the kickoff follows.